An analyst at a venture fund is preparing a memo on startups that build their products on language models. He needs concrete figures on whether such a company grew and whether its engineers actually shipped faster.

Anthropic's case study of AirOps, a software startup whose platform helps marketing teams win visibility in AI search, supplies three. In the year before the case study, AirOps grew its revenue fivefold (5x) and doubled its internal productivity. Its engineering timelines also shortened: after the company adopted the Claude Agent SDK, a collection of tools that helps developers build agents on top of Claude Code, moving from prototype to production took weeks where it had taken months. The case study credits the SDK with eliminating orchestration overhead. For the memo, the analyst would attribute these numbers to Anthropic's published account of AirOps.